The credit panel on the Claude for Government Analytics page displays Credits remaining for the account that the organization draws from, and beneath that figure it shows how much was used and how much expired. It exists only in the Self-managed tiers view. The panel appears if the organization manages its billing account or is the only organization on that account, and tenant administrators see it either way.